**Dos and don'ts when presenting eval grading to a Claude app's owner**

An eval for a Claude-powered app needs its owner's approval of the grading method. Three things usually get presented: the rubric (the criteria a judge model scores against), a pilot of a few graded cases, and side-channel metrics such as latency, cost and output tokens.

**The rubric**

- *Do* show the rejected criteria along with the kept ones, each with a line on why it was left out. The owner can then restore one.
- *Don't* send only the final list, which leaves the owner guessing whether a missing concern was ever considered.
- *Do* lift a specific complaint to its principle. "It shouldn't cite Wikipedia" becomes "cites credible sources".
- *Don't* keep two criteria that score the same underlying thing, since that quality would be counted twice.

**The side-channel numbers**

- *Do* lead with absolute values, for instance "19.8 s/turn, $0.031/call, 480 output tokens". They describe what the owner will feel in production.
- *Don't* offer "33% faster than baseline" by itself. Relative changes come second, because a bare percentage could describe 2 s or 20 s.

**The pilot verdict**

- *Do* treat one disagreement as decisive. If the owner would have scored even one pilot case differently, the rubric isn't ready.
- *Don't* stop at editing the wording. After each revision, grade and show a fresh batch, and continue until the owner's judgment lines up with the grader's.
- *Do* get an explicit yes on the final version.